**Saw "Legacy" next to Claude Opus 5 and panicked. Is it already switched off?**

*I inherited an app that calls it, and I don't know how to tell whether a model is still supported or how long I have.*

It is still available. Claude Opus 5 has the status Active (legacy). It was released on July 24, 2026, and its retirement will come not sooner than July 24, 2027. Anthropic does suggest considering a move to Claude Opus 5.6, the current Opus model, and offers a migration guide.

To answer the same question about any other Claude model, open the "Model deprecations" page in the Claude Platform docs. It gives the lifecycle status and the retirement commitments for every Claude model:

https://platform.claude.com/docs/en/about-claude/model-deprecations